QuickDesign's v0.5.3 search fix taught Spy Brands search, which queries QuickDesign's competitor ad library, to handle diacritics and prefix or suffix wrapping. With it, `flufie`, `myflufie` and `https://myflufie.com` all match the brand `Flufié`. The BFF backend being called may not have deployed v0.5.3 yet, so for names with unusual characters the QuickDesign skill has Claude try a few variants before calling it a real miss:

```bash
quickdesign spy brands --search "flufie"
quickdesign spy brands --search "flufié"
quickdesign spy brands --search "myflufie"
```